**`ActionContext.emailAPI`**

`ActionContext` is the object that action handlers receive in the Claude Agent SDK email-agent demo (TypeScript), similar to `ListenerContext`. It carries the `sessionId` and an `emailAPI` with five methods for reading mail. Four resolve to an array of `Email` objects, while `getEmailById` resolves to one `Email` or `null`.

```typescript
sessionId: string;
emailAPI: {
  getInbox(options?: { limit?: number; includeRead?: boolean }): Promise<Email[]>;
  searchEmails(criteria: EmailSearchCriteria): Promise<Email[]>;
  searchWithGmailQuery(query: string): Promise<Email[]>;
  getEmailsByIds(ids: string[]): Promise<Email[]>;
  getEmailById(id: string): Promise<Email | null>;
};
```